The beta header `analytics-usage-cost-2026-08-24` covers reporting usage and cost by project and project tag in the Usage and Cost Analytics API on Claude Platform. This reporting feature has beta status. Its group parameters (one row per project or per tag value) and its filter parameters (only named projects or tag values) are accepted by two endpoints: the usage endpoint and the cost endpoint.